**The request body that works for my coworker's organization gives me a 400 when I create an organization webhook endpoint. Doesn't 400 always mean a malformed payload?**

Not on this API. Organization webhooks (beta, Claude API) have two `400` cases that come from the state of your organization rather than from the fields you sent. The first is that the organization has no default workspace, which is where Anthropic stores its webhook endpoints. The second is that the request would leave the organization with more than 32 organization webhook endpoints. To check the count in Python, list what you have:

```python
client = anthropic.Anthropic()

endpoints = client.beta.organization.webhooks.list()

for endpoint in endpoints:
    print(f"{endpoint.id}: {endpoint.url} ({endpoint.state})")
```

If you already have 32, delete one you no longer need before creating another.